**Inconsistency checks in the employment-legal `customize` skill**

The `customize` skill of Anthropic's employment-legal plugin (anthropics/claude-for-legal) instructs Claude to flag the tension whenever a requested change would leave the practice profile internally inconsistent. It gives two examples. One is California in the jurisdictional footprint alongside an aggressive non-compete posture. The other is an aggressive risk posture paired with the rule "every termination goes to outside counsel".